**Four mistaken beliefs about Claude's prefix check, corrected**

Models with preserved thinking, including Claude Opus 5.6 and Claude Opus 5.5, record a fingerprint of what preceded each thinking block. When the block is sent back, the Claude API runs a prefix check that compares the current `system`, `tools` and earlier messages with that record.

**"Requests must be byte-for-byte identical."** They need not be. The comparison happens on parsed JSON, so reformatting a payload or reordering its keys leaves the thinking valid.

**"Any difference in the tool list is a failure."** One exception exists. A tool with `defer_loading: true` that nothing has referred to doesn't count, because Claude's context doesn't contain it until something refers to it. For other tools, a single changed word in a description is enough to fail.

**"Sending `prefix_mismatch_behavior` once settles the conversation."** This setting, found at `thinking.block_binding.prefix_mismatch_behavior` under the beta header `thinking-binding-controls-2026-08-01`, reaches no further than the request that includes it. Failing blocks keep failing on every subsequent request that sends them while the change remains.

**"One test tells me how Claude Opus 5.5 will always react."** With the setting unset, Claude Opus 5.5 can give a 400 error or no error. You can probe this: take a conversation holding a Claude Opus 5.5 thinking block, alter or add `system`, and send it to the same model with that beta header and the setting unset. A 400 saying `bound to a different conversation` is the error case. A 200 with `thinking_mismatch_allowed` entries in `input_transformations` means the failing blocks reached Claude. A 200 with an empty array shows nothing, so verify the block is there. Whatever appears holds for that one request only; handle both cases in code.